`@anthropic-ai/sdk/helpers/beta/environments` is the TypeScript SDK module that exports `WorkPoller`, the mid-level poller for self-hosted Claude Managed Agents environments. An orchestrator that starts a separate container for each session constructs it with a single object holding `client`, `environmentId`, `environmentKey` and `autoStop`:

```typescript
import { WorkPoller } from "@anthropic-ai/sdk/helpers/beta/environments";

const poller = new WorkPoller({ client, environmentId, environmentKey, autoStop: false });
```

Here `autoStop` is `false`, the setting for containers that make the stop call themselves. The `environmentKey` value is for the poller and is not passed into the containers.